When Claude asks to see a file, a community radio station's playlist assistant starts a fresh conversation containing only the file's text, and the original question is lost. With the Claude API's text editor tool, the application executes the `view` command, not the API, and then continues the same conversation. The follow-up request carries the original user message, Claude's assistant turn, a `user` message with a `tool_result` block, and the same `tools` definition. In the Python SDK:

```python
response = client.messages.create(
    model="claude-opus-5-6",
    max_tokens=1024,
    tools=[{"type": "text_editor_20250728", "name": "str_replace_based_edit_tool"}],
    messages=[
        {"role": "user", "content": "Find the duplicate song in friday.txt."},
        {"role": "assistant", "content": [
            {"type": "text", "text": "I'll open the playlist first."},
            {"type": "tool_use", "id": "toolu_01AbCdEfGhIjKlMnOpQrStU",
             "name": "str_replace_based_edit_tool",
             "input": {"command": "view", "path": "friday.txt"}},
        ]},
        {"role": "user", "content": [
            {"type": "tool_result",
             "tool_use_id": "toolu_01AbCdEfGhIjKlMnOpQrStU",
             "content": "1: Blue Morning\n2: Night Tram\n3: Blue Morning"},
        ]},
    ],
)
```

`tool_use_id` repeats the `id` of the `tool_use` block being answered.